**Healthy usage, departed sponsor**

Good usage numbers can hide a renewal risk when an account's executive sponsor has just left. An agent given a thorough prompt picks up the flag in the churn-signals knowledge base and advises "find a new champion first", while one given a lazy prompt calls it an "easy renewal". Attendees of the Claude Agent SDK workshop for Python (`anthropics/agent-sdk-workshop`) meet this scenario in the account-intelligence breakout, where the account is A-2201.